**How to create the federation rule for an MCP tunnel Helm install**

With programmatic access, the setup component of the Anthropic Helm chart for MCP tunnels (Claude Platform, research preview) authenticates to the Tunnels API through Workload Identity Federation. These steps prepare the rule it relies on.

1. Register your Kubernetes cluster's OIDC issuer.

2. Determine the setup component's ServiceAccount name. It lives in the release namespace and follows Helm's `fullname` convention. A release called `mcp-tunnel` yields `mcp-tunnel-setup`. For any other release name, check before creating the rule:

```bash
helm template <release> ... | grep -A2 'kind: ServiceAccount'
```

3. Create the rule. For release `mcp-tunnel` in namespace `mcp-tunnel`, the fields are:

| Field | Value |
| --- | --- |
| Subject | `system:serviceaccount:mcp-tunnel:mcp-tunnel-setup` |
| Audience | `api.anthropic.com` |
| Scope | `workspace:manage_tunnels` |

4. Check the audience field before saving. The Claude Console form suggests `https://api.anthropic.com`, whereas the chart defaults to `api.anthropic.com` without a scheme. Authentication fails on any difference between the two strings. Enter the scheme-less form in the rule, or keep the suggestion and set `api.wif.audience` to `https://api.anthropic.com` in `values.yaml`.

5. If the tunnel belongs to a workspace other than the organization's default, add the rule's service account to that workspace, since the Tunnels API bases authorization on the service account's workspace memberships. Set `api.wif.workspaceId` to the `wrkspc_...` ID as well.

6. Record the rule's ID, which begins with `fdrl_`. It goes into `values.yaml` as `api.wif.federationRuleId`, next to `api.wif.organizationId`, which holds your organization's UUID.